**Update User Profile: body parameters and headers**

The Claude API's Update User Profile endpoint, `POST /v1/user_profiles/{user_profile_id}`, edits the record of an entity that a platform serves. It takes four body parameters, and each one is optional:

- `access_type`
- `external_user_details`
- `metadata`
- `name`

Its header parameters are two optional strings, `anthropic-version` and `anthropic-workspace-id`. Fields that the body leaves out keep their stored values.